**Do I need to tell Claude Code which tools to use, step by step? Say all I type is "fix the failing tests."**

That short prompt is enough to get started, because Claude chooses its tools based on your prompt and on what it learns along the way. For "fix the failing tests," Claude might:

1. Run the test suite to see what's failing.
2. Read the error output.
3. Search for the relevant source files.
4. Read those files to understand the code.
5. Edit the files to fix the issue.
6. Run the tests again to verify.

This is one possible sequence, not a fixed script. Every tool use hands Claude new information, and that information shapes the step that follows.